**`/usage-credits` in Claude Code**

`/usage-credits` is the name that Claude Code 2.1.144 (May 19, 2026) gave to the command previously called `/extra-usage`. The change was part of a wider rename in that release, which replaced the term "extra usage" with "usage credits" throughout the text of the command-line interface (CLI). The old command name kept working after the rename.